21 CFR 812.150(a)(1) is cited in the device-protocol example text of the NIH/FDA protocol template in Anthropic's clinical-trial-protocol skill. As the template presents it, an investigator shall submit a report of any unanticipated adverse device effect occurring during an investigation to the sponsor and to the reviewing Institutional Review Board (IRB). The report is due as soon as possible, and in no event later than 10 working days after the investigator first learns of the effect.